**Q: The agent called my custom tool in a Claude Managed Agents session and my code ran it. How does the result get back?**

Post a `user.custom_tool_result` event to the Claude API's beta Send Events endpoint, `POST /v1/sessions/{session_id}/events`. The field that ties the result to the call is `custom_tool_use_id`, a string of 1 to 128 characters holding the id of the matching `agent.custom_tool_use` event:

```json
{
  "events": [
    {
      "type": "user.custom_tool_result",
      "custom_tool_use_id": "<id of the agent.custom_tool_use event>",
      "is_error": false
    }
  ]
}
```

The tool's output goes in the optional `content` array. Take the id from the `agent.custom_tool_use` event directly. A `session.status_idle` event may list it in `stop_reason.event_ids` too, but that event can come much later, or never.